# Scenario: finding Tuesday's session in Claude Code

Marco has worked through many Claude Code sessions this week and needs to get back to one from Tuesday. His options come from three February 2026 releases.

He starts in the terminal with the resume picker, the list from which a past session is reopened. Older versions showed 10 sessions initially. Claude Code 2.1.47 (February 18, 2026) raised that initial count to 50 for faster session discovery, so far more of his week appears at once.

The entry is there, but it takes him a while to recognize it, so after resuming he runs `/rename` with no arguments. As of 2.1.41 (February 13, 2026), that form of the command produced a name automatically from the conversation context. The title of his terminal tab changes too, because 2.1.47 made `/rename` update the tab title by default.

The session involves teammates, the agents he collaborates with in a multi-agent setup. Out of habit he reaches for Shift+Up, then recalls that 2.1.47 simplified teammate navigation to Shift+Down alone. The key wraps around, so repeated presses bring him back to the start of the list.

Later he switches to VS Code to look for a different conversation. There the session picker has shown the git branch and message count since 2.1.33 (February 6, 2026), and he can search by branch name. One session he wants is on claude.ai. Because he is an OAuth user, the remote session support added in 2.1.33 lets him browse to it and resume it from VS Code.